Lena's startup calls the Claude API directly from Anthropic through Claude Platform, with five workspaces that all store nothing. She wants to try a Mythos-class model in the prototyping workspace and fears she must change all five.

Her workspaces use zero data retention (ZDR), and retention is set per workspace. Covered models (Mythos-class models and similar future models that Anthropic designates) require 30-day retention of prompts and outputs under a policy effective June 9, 2026. To use them, she opens the developer console, goes to Workspace > Manage > Privacy Controls for the prototyping workspace, and turns on retention. She repeats this only for workspaces where she wants covered models. Her other ZDR-enabled workspaces keep ZDR. The Anthropic Trust Center holds the related documentation.